Claude Cowork, Anthropic's product for delegating tasks to Claude, sends decisions back to the user. Anthropic says that when Claude reaches a call only the user can make, it asks, and the question arrives on the user's phone. The user can redirect a draft in the middle of a meeting and Claude carries on from there. According to Anthropic, nothing ships until the user has reviewed and approved it.